**What the person has seen before a `user_profile_already_linked` redirect**

`user_profile_already_linked` can reach an app's redirect URI in Claude Platform OAuth linked billing (beta) because the customer's Claude organization already has a connection through another of the app's user profiles. For that cause, `auth.claude.com` has already asked the person to contact the app's developer with this error code. The matching `error_description` starts `This organization already has an active connection`.